A developer deciding whether a Zoom integration should rely only on Zoom APIs, only on MCP, or on a hybrid of the two has a dedicated guide that applies official Zoom criteria to that choice. The file is `use-cases/apis-vs-mcp-routing.md`, and the use-case index of the `zoom-general` skill lists it under the title "APIs vs MCP Routing". The skill belongs to the Zoom plugin for Claude in the GitHub repository anthropics/knowledge-work-plugins.